# Forum answer: "I asked for billing, so why does my token say `workspace:inference`?"

> We requested `billing:attribution` through Claude Platform OAuth. The token response has a different scope and no refresh token. Did approval fail?

Nothing failed. Claude Platform OAuth is a Beta Service that might not suit production use, and both things you saw are its normal behavior for a billing connection.

**The scope you request and the scope you receive are different values.** You ask for `billing:attribution` so that you can charge a customer's Claude organization for the Claude API requests that customer directs you to make. The token endpoint then reports `workspace:inference` in `scope` every time, on the code exchange and on refreshes alike. Drop any check that compares the two strings. Your request used the right name: `org:billing_attribution` is deprecated in its favor.

**What the token is.** It's a `Bearer` token with `expires_in` capped at `3600` seconds. It authenticates as your app's operator service account and runs in your app's default workspace, the setting that the API calls `connection_token_workspace_id`. The customer enters the picture through billing: a call to `/v1/messages` or `/v1/chat/completions` made with this token is charged to that connection's customer. The token works on a fixed list of endpoints, and every other endpoint refuses it.

**The missing refresh token.** A `refresh_token` comes back only if the customer approved `offline_access`, and `refresh_token_expires_in` (seconds until that token expires) is left out when there is none. To get one, set `scope` in the pushed authorization request to:

```text
billing:attribution offline_access
```

`offline_access` can't be requested by itself on a billing connection. It has to accompany `billing:attribution`.